**`allowedMcpServers` scope change in Claude Code 2.1.259**

`allowedMcpServers`, the allowlist for MCP servers in Claude Code, was narrowed in Claude Code 2.1.259 (September 2, 2026) to govern only the servers that users add. The change carried a warning: a literal `managed-mcp.json` server that the allowlist used to filter out would load on upgrade. To keep such a server off, the setting to use was `deniedMcpServers`.